After an AI agent sends a message, it may need to learn whether that message reached its destination. One Claude Marketplace listing addresses this with the possibility of getting delivery reports back, which tell the agent whether the message landed. The same listing says that one tool call is enough to send over SMS, RCS, MMS, and Viber. These claims come from the listing for Infobip Message, which sends messages through Infobip in Claude.